A note-taking app lets writers pick a Claude model from a dropdown and press "Tidy up this chat" to shorten a brainstorming session. Its developer needs to know for which entries that button should be active on Claude Models on Google Cloud (Google managed).

The button maps to on-demand compaction, a Messages API beta that returns a signed summary block when a request carries `"compaction": {"type": "summarize"}` and the `compact-2026-09-04` header. Seventeen models support it there:

- Claude Fable 5.2, 5.1 and 5
- Claude Mythos 5.2, 5.1 and 5
- Claude Opus 5.6, 5.5, 5, 4.8, 4.7 and 4.6
- Claude Sonnet 5.6, 5.5, 5 and 4.6
- Claude Haiku 5.5

The identical list applies to Claude Models on Google Cloud (Anthropic managed) and Microsoft Foundry (hosted on Anthropic). Microsoft Foundry (hosted on Azure) has its own shorter list of seven, so a deployment there needs a separate allowlist.